Oluwaseun has an empty Postgres database and an agent whose conversations he wants saved there. He was about to hand-write a table definition and a guard so that restarts don't try to create it twice.

The reference `PostgresSessionStore` in the Claude Agent SDK for Python handles that. It is an example `SessionStore` adapter, copied into your project and not maintained as production code, that mirrors session transcripts to Postgres. Its `create_schema()` method runs an idempotent `CREATE TABLE IF NOT EXISTS`, so repeated calls are safe.

```python
import asyncpg
from claude_agent_sdk import ClaudeAgentOptions, ResultMessage, query

from postgres_session_store import PostgresSessionStore

pool = await asyncpg.create_pool("postgresql://...")
store = PostgresSessionStore(pool=pool)
await store.create_schema()

async for message in query(
    prompt="Hello!",
    options=ClaudeAgentOptions(session_store=store),
):
    if isinstance(message, ResultMessage) and message.subtype == "success":
        print(message.result)
```

He should not share this pool with request-handler code that holds connections.